An IT analyst at a commercial insurer has three letter drafts from the communications team: one grants a request, one refuses it, and one asks the provider for more documents. He needs to know how the Prior Authorization Review skill, a Claude Code skill in anthropics/healthcare, decides which draft goes with which outcome.

The skill picks a custom letter template by keywords in the file name. A file whose name contains "approval" or "approve" is used for approval letters. A name containing "denial" or "deny" marks a denial letter template. A name containing "pend" or "pending" marks a pend letter template, the kind that lists required documentation and a deadline for submitting it. He renames each draft so it carries the right keyword before placing it in the templates folder, which the skill searches during Subskill 2 (Decision & Notification).